After saving the Gong access key and secret in Claude Tag, Diego, a sales enablement manager with admin rights, starts writing a long cheat sheet about Gong's API. His plan is to paste it into every thread so that Claude knows which requests to make when someone asks about a customer call.

There's a ready-made piece for that job. The Gong connector in Claude Tag supplies the credential and calls Gong's HTTP API, and it should be paired with the Gong plugin from Anthropic's plugin marketplace so Claude knows how to call that API. Diego adds the plugin on Claude Tag's **Skills and plugins** tab, at `claude.ai/admin-settings/claude-tag?access=plugins`. The connector and the plugin are added on different tabs: the connector on **Claude's connectors**, and the plugin on **Skills and plugins**.